A no-code workflow builder is adding a settings panel for a step in which a fast model can ask a stronger one for direction. The front-end developer needs the full list of fields to draw and isn't sure whether the panel's shared tool options apply.

The step maps to the advisor tool, in beta on the Messages API with the header `advisor-tool-2026-03-01`. An executor model doing the task consults an advisor model through it. The definition has six parameters of its own. `type` (`"advisor_20260301"`), `name` (`"advisor"`) and `model` are required, while `max_uses`, `max_tokens` and `caching` are optional.

It also accepts four generic properties available on any tool definition: `cache_control`, `allowed_callers`, `defer_loading` and `strict`. The panel should keep `caching` and `cache_control` as separate fields, since `caching` is the on/off switch for prompt caching of the advisor's own transcript.